**Provider requirements for Claude Code's advisor**

The advisor tool, a deprecated Claude Code feature that lets Claude consult a second model, works with three providers: the Anthropic API, Claude Platform on AWS, and Claude Models on Google Cloud (Anthropic managed). On Claude Platform on AWS and on Claude Models on Google Cloud (Anthropic managed), it requires Claude Code v2.1.300 or later. The advisor is not available on Amazon Bedrock, Google Cloud's Agent Platform, or Microsoft Foundry.